Lead Maintainers occupy the top level of the Model Context Protocol (MCP) governance hierarchy defined in SEP-932, a Specification Enhancement Proposal created on 2025-07-08. They have three powers: they can veto any decision, they appoint and remove Core Maintainers (the group responsible for protocol evolution and project direction), and they have admin access to all infrastructure. SEP-932 has Final status and is a historical record, so changes made afterward do not appear in it.